Shipping a new agent version on the day Anthropic releases a new model is a recurring practice at Replit, where each Claude release serves as the base for the next agent. Early research previews feed that schedule; Michele Catasta, Replit's President and Head of AI, compared getting one to "receiving a shiny toy at Christmas" and called discovering its capabilities the most exciting window before the grind to launch. Of the same-day launch he said, "There was an incredible marketing pop."